**Agent config vs. environment config: what goes where?**

*Terse version please. Claude Managed Agents, two configs, what's the split?*

One says what the agent is, and the other says where it runs.

- The **agent config** defines the agent through its tools, skills, model and system prompt.
- The **environment config** defines the sandbox in which the agent's tools execute.

To decide which one to touch, ask what the change is about. Adding a skill or rewording the system prompt is a change to the agent config. A change to the sandbox belongs in the environment config. You supply both, and each run of the agent is called a session.